Two of the four AI Fluency competencies operate inside a piece of work, and the other two operate around it. Inside, a person uses Description and Discernment. Around it, the same person uses Delegation and Diligence. Because the first pair (the inner loop) runs within the second pair (the outer loop), Anthropic's 4D Framework calls the arrangement the Two Nested Loops.